The Claap plugin for Claude is not read-only. Through it, Claude can create AI fields (Claap's structured labels for customer signals) and views, update contacts, and move a deal's stage, amount or owner. Claap's Claude marketplace listing describes these actions as "written straight through to your connected HubSpot", so they reach the HubSpot account that the user has linked.